**Explaining tool output without breaking validation**

A developer's search tool wants to tell Claude which query produced its hits. On the Claude Messages API, a tool result made of citable hits has no room for a free-standing comment, since every block in it must be a search result. The workaround is to append the comment to one hit's own text list, where Claude can read it and also cite it. That list is the `content` array of a `search_result` block. In Python, with `hits` as the tool's list of `search_result` dictionaries:

```python
hits[0]["content"].append(
    {"type": "text", "text": "Matched on the query: pricing plans."}
)
```